An editor at a home-repair video channel has a finished episode to put online, three older videos with vague titles, a playlist that needs one video swapped out, and a backlog of viewer comments.

Windsor.ai for Social Media, which is listed in the Claude marketplace, can make each of these changes on YouTube. It uploads videos. It replies to comments and moderates them. It edits titles, descriptions, tags and privacy. And it adds videos to playlists or removes them. With the channel's YouTube account connected, the editor can ask Claude to upload the episode, rewrite the three titles along with their descriptions and tags, remove one playlist video and add another, and work through the comments. The connector's listing says that Claude asks the user to confirm each change before it runs.